# Worked example: two runs of the Security posture check

A team uses the Compliance API to compare, once a day, the Security posture endpoint's results with the attestation activities in its SIEM store. Each control is either set aside or matched to a row of the decision table, which gives a verdict of Match, Expected, or Look into. Run 1 is the team's first run for the organization.

**Run 1, `directory_sync_enabled`.** The store holds an `attested` activity with `accepted_risk`, created at `2026-10-20T15:04:00.220114Z`. The response shows `failed_check_accepted_risk`, `state` `in_force`, and the same time in `attested_at`. The times agree and the two values pair, so this is row 1, Match.

**Run 1, `allowed_invite_domains`.** The store is empty for this control, and the response has `status` `descriptive` with `attestation` `null`. Rule S4, which skips entries that are `descriptive`, `not_applicable`, or `not_evaluated`, sets it aside.

**Run 1, `oauth_conditional_access`.** Nothing is stored, yet the response carries an `attestation` whose `state` is `review_due`. An attestation without an activity is row 10, Look into. On a later run, the team would re-read the Activity Feed and allow 15 days for an activity before storing and flagging a placeholder, the record that stands in for the missing activity. Since this is the first run, the placeholder is stored at once and nobody reviews it.

**Run 2, `oauth_conditional_access`.** The response has not changed. The placeholder, built from the run 1 entry and marked as having no activity, now reads as an `attested` activity at the same `attested_at`. Equal times with `state` `review_due` fit row 5, Expected. The attestation is not in effect, so the team acts once on `review_due`.

Should an activity later arrive whose `created_at` equals that `attested_at`, it takes the placeholder's place.